**Two authoring skills compared: AI Builder v1 and Classic pages in Unbounce Landing Page Builder**

The Claude marketplace lists a plugin named Unbounce Landing Page Builder, which is for authoring and managing Unbounce landing pages through Unbounce MCP. Two of its skills deal with authoring, and they divide the work by page type. One addresses Unbounce AI Builder v1 pages, and the other addresses Classic Unbounce landing pages.

| | mcp-ai-builder-authoring | mcp-page-authoring |
|---|---|---|
| Page type | Unbounce AI Builder v1 page | Classic Unbounce landing page |
| What the skill provides | How to build or edit the page | Best practices for authoring the page from HTML/CSS/JS |
| Route | Unbounce MCP | Unbounce MCP |
| Tools | `get_ai_builder_catalog`, `create_ai_builder_page`, `get_ai_builder_document`, `edit_ai_builder_page`, `create_ai_builder_variant`, among those it uses | `create_page_from_html`, `create_variant_from_html`, `update_variant_from_html` |

The tool names make the two sets easy to tell apart. All five AI Builder tools named here contain `ai_builder`, while all three Classic authoring tools end in `_from_html`, matching that skill's starting material of HTML, CSS and JavaScript.

Both sets include a tool that has "variant" in its name. On the AI Builder v1 side it is `create_ai_builder_variant`. On the Classic side there are two, `create_variant_from_html` and `update_variant_from_html`. A person working on an AI Builder v1 page therefore falls under mcp-ai-builder-authoring, and a person writing a Classic page in HTML/CSS/JS falls under mcp-page-authoring.